**My agent code has always treated `end_turn` as "conversation finished". Now that I've declared the `wait` tool, Claude will always use it to wait, correct?**

No. In a typical run of Anthropic's example async tool loop, `claude-opus-5-6` waits for a background call in one of two ways: it calls `wait`, or it ends its turn. It might first say that the tests are running. A Messages API loop must handle both and keep going when the turn ends with a call still running.

The Python example handles a response with no tool calls like this:

```python
if not calls:
    add_response(response.content)
    late_results = take_finished(MAX_IDLE_SECONDS)
    if not late_results:
        return
    add_results(late_results)
    continue
```

Those helpers store the response, wait up to 1800 seconds for a running call to finish, and store its late result for the next request.